**Q: My RAG answers are longer than the reference answers and phrased differently. Won't the Cookbook's end-to-end eval fail them for not matching?**

Matching text isn't the test. In the Claude Cookbook "Retrieval augmented generation" guide (published July 2, 2024), the judge model, Claude 3.5 Sonnet in the recorded run, graded on substance. The pipeline's response (the Generated Answer) passed when it contained the key points of the reference (the Correct Answer), left out nothing critical and contradicted nothing. Different phrasing was accepted, and so was added detail that stayed consistent with the reference.

One recorded example concerned classification success metrics. The response listed the same metrics as the reference, then explained each in more depth, and the judge marked it correct because the extra material only elaborated.